**Q: If I ask Claude to make a sharing link for a SharePoint file, can I send it to a vendor outside our company? And will they be able to edit it?**

No, the vendor won't be able to use it. With the local Microsoft 365 connector in Claude Desktop, Claude creates links through the `sharepoint_create_sharing_link` tool, and such a link works only for people in your organization, after they sign in. For colleagues, the link is view-only unless you ask Claude for an edit link. Your existing Microsoft 365 rules still apply too: if the tenant's or the site's sharing settings don't allow the link, Microsoft 365 refuses it. The tool arrived in Claude Desktop 19.9903.0, under the `Files.ReadWrite.All` scope.